**Q: For the EFS link request on Bedrock, can `workspace_arn` just be the project ID, like `proj_abc123def456`? And will any team member's credential do?**

No on both counts. When a platform links an Amazon Bedrock project to an end customer's user profile for Enterprise Frontier Safeguards (EFS), `workspace_arn` must be the project's ARN exactly as AWS returned it, for example:

```text
arn:aws:bedrock:us-east-1:123456789012:project/proj_abc123def456
```

The profile's ID, which starts with `uprof_`, goes in the URL path:

```text
/v1/user_profiles/{profile_id}/providers/aws/bedrock_workspaces
```

The credential has to belong to an Organization Admin of your Anthropic organization. The endpoint also takes the project's `application_token` in the body and the beta header `anthropic-beta: user-profiles-bedrock-workspaces-2026-10-21`.